Sync from GitHub fills in a Claude design system when a brand's colors, type and components already exist in code. Claude asks which repository to read and what to bring in, then reads the code and imports colors, type styles, spacing, corner radii, fonts, logos and docs. It is designed to leave the repository unchanged. Naming the folder that holds the interface code gives Claude less to read than the whole repository. Design systems are in beta on Pro, Max, Ultra, Team and Enterprise plans, not Free.